Quoting a rooftop solar job takes a panel lookup, an inverter lookup and a shading estimate for each roof face. An installer's developer is tired of paying a model round trip for every one and asks which Claude Platform API should host a version where one script makes all the calls. Both the Messages API and Managed Agents are under consideration.

Programmatic tool calling is the match, since it lets Claude call tools from code running in a code execution container, without re-sampling the model between those calls. It is offered through the Messages API. In Managed Agents it is not available, so that option drops out for this piece.

Support is also limited to select models, such as Claude Opus 5.6 or Claude Sonnet 5.6. The request must include the code execution tool at version `code_execution_20260120` or later.